`anthropic-efs-ingest` is an example of a fixed IAM role name. A new Amazon S3 bucket with such roles fails the Admin API's External Storage activate request (customer-owned storage, Enterprise Frontier Safeguards beta), and the first `message` in `error.details.failed_checks` starts with "Anthropic could not assume the verify role". The fix is to delete that External Storage, register a new bucket name, and use Anthropic's setup file. Role names are the first thing to check for this message. If they aren't the cause, confirm your setup was created from the setup file, then check whether an AWS organization policy is blocking Anthropic.